**Study plan: from no account to RAG with Voyage AI embeddings**

This plan suits a Claude developer who is new to embeddings, the numerical representations of text that make semantic similarity measurable. Anthropic does not provide an embedding model, so the plan uses Voyage AI by MongoDB. Other embeddings vendors are worth assessing for a specific use case.

**Stage 1: get access.** Voyage AI models are reached with a model API key, and generating one requires a MongoDB Atlas account. After signing up or logging in, open an Atlas project and select **AI Model APIs** from the navigation bar. Click **Create model API key**, give the key a name, and finish with **Create**.

**Stage 2: learn the retrieval idea.** Semantic search happens in vector space. Each document is converted into an embedding, the query is converted into an embedding as well, and a nearest neighbor search uses distance in the embedding space to select the most relevant document. The quickstart in Claude Platform's embeddings guide shows this on six documents, embedding both the documents and the query with `voyage-4`. Reproduce it before moving on.

**Stage 3: build RAG.** RAG stands for retrieval-augmented generation. The Claude Platform cookbook has a detailed recipe for doing it with embeddings, and the recipe includes vector databases: https://platform.claude.com/cookbook/third-party-pinecone-rag-using-pinecone.

**Stage 4: review deployment on AWS.** AWS Marketplace also carries Voyage AI models, where they are found through MongoDB's seller profile. The steps for deploying them are in the MongoDB documentation under "Deploy Voyage AI models using AWS Marketplace".